**A validator that forbids anything new**

A container port's integration checks each Claude session record against a fixed schema and sends anything with an extra property or an unfamiliar app name to an error queue. It works today, but it would stall when the response grows.

Handlers for Compliance API sessions (Claude Enterprise only) should be forward-compatible, because new product surfaces ship over time. That means two things: pass through `product_surface` values that the code does not recognize, and ignore fields that it does not expect. In Python, picking out the needed keys does both:

```python
def to_row(session):
    return {
        "id": session["id"],
        "user_id": session["user"]["id"],
        "product_surface": session["product_surface"],  # any string, or None
        "updated_at": session["updated_at"],
    }
```

The value is stored as free text with no allowlist, and the column accepts `null`, which local sessions return when the product was not recorded.